**Q: Already have a passing Claude config. The next tier down failed at low effort. How many more effort levels do I try on it?**

One or two notches at most. In an eval-driven cost search over Claude model tiers and effort levels, your passing configuration is the incumbent, and its cost is called c*. From that point, the rightward walk to higher effort on a failing tier has two limits. Each cell you step into must be projected to cost less than c*, and the walk is capped at one or two effort notches. The cap exists because quality is only weakly monotone in effort: extra effort does not raise the score dependably enough to justify chasing it further. If the low-effort fail was within the noise bar of your quality floor, re-test it before stepping right.